Cleanup is still possible on a Claude Managed Agents memory store (public beta) that no longer accepts writes. If a token turns up in one of its text files, a developer can use the API to read that memory, delete it, and redact the earlier snapshots known as memory versions. Removing the entire store is allowed as well. All four actions stay available on a store that has gone through `archive`.